The "Regulatory Compliance" safeguard in Anthropic's Guidelines for Organizations Serving Minors includes a public statement of compliance. An organization that lets minors interact directly with a product incorporating Anthropic's API(s) should clearly state that it complies with applicable child safety and data privacy regulations, such as COPPA in the United States. The statement belongs on the organization's website or in similar public-facing documentation.